`build-mcp-server`, the entry skill of Anthropic's mcp-server-dev plugin, tells Claude that its first job is "discovery, not code". The stated reason is that Model Context Protocol (MCP) servers come in many forms, and picking the wrong shape early causes painful rewrites later. Claude is instructed not to start scaffolding until the skill's Phase 1 questions about the use case are answered, and to ask them conversationally, batched into one message. If the user's opening message already answers them, Claude is to acknowledge that and skip straight to the recommendation.